**Where the 320x240 size comes from in the Zoom Video SDK Windows example**

Each video window in the Zoom plugin's Windows rendering example starts at 320 by 240, at position 0, 0, and keeps those dimensions only until `UpdateLayout()` resizes it. The window is a visible, bordered child of the app's parent window, and it uses the simple static window class. These arguments to `CreateWindowExW` define it:

```cpp
L"STATIC",  // Simple static window class
L"",
WS_CHILD | WS_VISIBLE | WS_BORDER,
0, 0, 320, 240,  // Size will be set by UpdateLayout()
m_parentWindow,
```

The method holding this call is `VideoCanvasManager::CreateVideoWindow()`, which returns the new `HWND`.